Yusuf's company received a warning email from Anthropic, yet his alert script stayed silent. The Python script watches the cases about flagged messages and checks each one for `case["enforcement_action"]` having the type `warning_letter`.

That check can never match. On cases from the Claude API's beta List Review Cases endpoint (`GET /v1/compliance/review/cases`), the singular `enforcement_action` field is deprecated. It holds the case's `refusal`, or null when no refusal applied, and it never has another type.

The replacement is the plural `enforcement_actions`, an array that also lists warnings (`warning_letter`) and bans (`organization_banned`). Yusuf changes the script to read it, where `case` is one item of the response's `data` array:

```python
types = [action["type"] for action in case["enforcement_actions"]]
if "warning_letter" in types or "organization_banned" in types:
    print("Needs attention:", case["id"])
```